**If a background session in Claude Code freezes or its terminal host dies, can I just restart the row? I figured that works for any row.**

It works for conversations, with one exception. The supervisor, the background service behind agent view (`claude agents`, in research preview), runs each background session's terminal in its own host process. When that process dies or stops responding, Claude Code shows the reason and offers a restart. The conversation is saved in both cases, and the restart resumes it. A row running a shell command is never restarted, whether you press `Enter` or run `claude attach`, because that would run the command again. Both the row's message and `claude attach` say the command isn't run again.